**Our team agrees on things in calls and chats, and a while later nobody remembers who was supposed to do what. Would Zoom Agentic Search help dig that up?**

That is one of the uses its Claude Marketplace listing describes, under the heading "Surface what’s buried." According to the listing, Zoom Agentic Search can find decisions, action items and other work context buried deep in meetings, chats and documents. Zoom Agentic Search is an AI enterprise search product powered by Claude, so you would ask your question within Claude in natural language, such as which action items came out of a planning meeting, and receive a synthesized response.